**Before the first usage or cost request in Claude for Government**

Two things must be in place before an organization can read its usage and estimated cost over HTTP: a switch that starts out off, and an admin API key created with **Usage and cost reports** selected. The switch is in the organization admin portal at **Settings > Config**, under **Admin Console**; after turning it on, click **Save changes**. A **Locked by your tenant** label means the change has to come from a tenant administrator. The switch carries the name of the beta feature it controls, **Analytics API**.